**Q: We're tidying up our organization's telemetry setup. With the Anthropic Python SDK, how do I see the destinations we have and get rid of one we no longer use?**

List them first, then delete by ID. Both methods are on the beta resource `client.beta.organization.telemetry_destinations`. `list(**params)` sends GET /v1/organizations/telemetry_destinations and returns a `SyncPageCursor[BetaTelemetryDestination]`. `delete(destination_id)` sends DELETE /v1/organizations/telemetry_destinations/{destination_id} and returns a `BetaDeletedTelemetryDestination`.

```python
# client is your Anthropic Python SDK client
destinations = client.beta.organization.telemetry_destinations.list()

deleted = client.beta.organization.telemetry_destinations.delete(
    destination_id
)
```

Watch the types if you annotate your code. The items in the list are `BetaTelemetryDestination` objects, while the delete call hands back the separate type `BetaDeletedTelemetryDestination`. The `destination_id` is the only argument that `delete` takes.